The Azure-hosted form of Microsoft Foundry lets the Messages API turn off thinking on six Claude models. Claude Opus 4.8, Claude Sonnet 5 and Claude Haiku 4.5 are available. Claude Opus 5, Claude Haiku 5.5 and Claude Sonnet 5.5 are available too, but only at `high` effort or lower. For `thinking.type`, Claude Opus 5 and Claude Haiku 5.5 take `disabled`, while Claude Sonnet 5.5 takes `between_tools`. Microsoft Foundry (hosted on Anthropic) has a separate, longer list.